`antwork-ideas` is a skill in the Antwork social-media plugin for Claude that supplies content ideas, hooks or angles for a user's social posts. Its description says the suggestions are grounded in what has actually worked for that user's account, and it sets this apart from generic brainstorming.